Users of the Claude apps do not have to start from scratch in every conversation, Anthropic said on November 20, 2025. Someone who mentions a planned Q1 launch, or a liking for prose instead of bullet points, can expect Claude to retain that detail. The feature responsible is memory, which tracks working style, projects and preferences and carries that context into later conversations.